A parts-finder for vintage camera repair shops sends `claude-sonnet-5-6` through hobbyist stores. Its developer notices that the API accepts every tab report and concludes the page data must be safe.

Acceptance only means the format passed. With the browser use tool (`browser_toolset_20260801`), the application describes open tabs in a `browser_state` content block, and the API turns that block into text Claude reads. Each tab's `title` and `url` were chosen by the website, so a hostile store can plant instructions there. This makes the block a prompt-injection surface.

The API does cap each value at 4,096 characters and disallows control characters, but those limits are a minimum and offer no defense against a short, well-formed instruction. The repair tool's code should sanitize page-supplied URLs before filling `tabs`, and truncating or dropping suspicious titles is also worthwhile.